The Tools tab of the Inspector, the side panel in the Claude Console's session viewer, lists the tools that a Claude Managed Agents (beta) session's agents are configured with. Alongside the tools it reports call counts, failures and median duration. Selecting a tool brings up its calls, and from there you can jump to one of them in the transcript, the viewer's display of the conversation.